Cost API is the name for `/v1/organizations/cost_report`, the cost endpoint of Claude Platform's legacy Usage and Cost API, which is supported for Claude Console organizations. It breaks spending down at the service level and covers three cost types: token usage, web search and code execution. Every amount is in USD and is written as a decimal string in the lowest unit, cents, so `"250"` means $2.50. Time buckets, the fixed intervals into which data is aggregated, come in one size here: daily (`1d`). New integrations should use the Usage and Cost Analytics API, which is in beta.